**I've got a half-finished contact spreadsheet. Some rows have just a LinkedIn link, others a name and company. Can RocketReach in Claude fill in the gaps from that?**

Both of those starting points work. The RocketReach connector for Claude can enrich an existing list, meaning add data to records you already hold, from four kinds of input: LinkedIn URLs, names and employers, email addresses, or NPI numbers. Your rows with a LinkedIn link fit the first kind and your rows with a name and company fit the second. RocketReach's listing in the Claude marketplace gives these inputs, and it counts enrichment among the service's purposes alongside sales prospecting, lead generation, recruiting and research.